An auto repair shop takes appointments through a PHP website, and the owner's nephew wants Claude to explain estimates in friendly language. He plans to experiment in an empty folder first and needs to know what to install.

The Anthropic PHP SDK comes from Composer, and the quickstart installs it in the same command as Guzzle 7:

```bash
mkdir claude-quickstart && cd claude-quickstart
composer require "anthropic-ai/sdk" "guzzlehttp/guzzle:^7"
```

The package names are `anthropic-ai/sdk` and `guzzlehttp/guzzle`, the second with the `^7` constraint. His script, `quickstart.php`, loads the SDK through the autoloader on its first lines:

```php
<?php
require 'vendor/autoload.php';

use Anthropic\Client;

$client = new Client();
```

Once the request code is added, `php quickstart.php` runs it. Before that, he either signs in with `ant auth login` or exports `ANTHROPIC_API_KEY`, and the SDK uses those credentials automatically.